Between appointments, Noor, who owns a small software consultancy, has about five minutes to read a marketing plan. She wants to know what she will receive and whether it will be short enough to act on.

The content-strategy skill in Anthropic's Small Business plugin has Claude build a 30-day brief in six parts:

1. **Executive summary**, 1–2 sentences
2. **Push hard**, the top 2–3 products, each with a recommended content angle such as "Case study on ROI" or "How-to video"
3. **Hold steady**
4. **Reposition or pause**
5. **Seasonal opportunities**
6. **Recommended offers**

The skill gives 200–400 words as the example length and describes the brief as "brief and actionable, not essay-length". Noor can read the summary for her best sellers, then go to Push hard for where to put her effort.